**Q: Can my bootstrap endpoint return everything for Claude for M365, so the manifest is nearly empty? I'd like to vary `graph_client_id` by team.**

Not that key. Five keys can't be set by an ID token claim or by the response from a bootstrap endpoint (your service that returns per-user configuration), so they must stay in the add-in manifest:

- `entra_sso`
- `graph_client_id`
- `graph_cloud`
- `entra_scope`
- `gateway_auth_source`

The restriction holds whether the add-in signs in through Anthropic's Microsoft Entra application or through your own Entra app registration. With Anthropic's application, `bootstrap_url` stays in the manifest too, since it isn't among the eight connection keys that application passes. Keys outside this list, such as `disabled_features`, can be returned from the endpoint to vary them per user.